One progress bar in a landscaping firm's internal portal shows 130%. It is meant to display what share of an estimator's Claude chat messages went into the "Riverside Park" project, dividing the project figure by the overall chat figure.

Both numbers are the chat `message_count` from the List User Activity endpoint of the Claude Enterprise Analytics API, one fetched with the `project_id` filter and one without. With the project fix scheduled for November 24, 2026, which applied to data from November 20, 2026 (UTC) onward, the filtered count could be the higher of the two.

The reason lies in where messages are counted. Without the filter, some of the project's messages count in `chat_cowork_unified_metrics.sessions.message_count` instead. The unfiltered chat count is therefore not a complete total for the user, and the portal should not treat it as the upper limit for the project figure.